**Q: Does an assistant on Inkbox have any way to carry context from one conversation to the next?**

It does. According to its Claude marketplace listing, the Inkbox plugin lets an AI assistant maintain a contact book and notes, and these carry context between conversations. The connector exposes tools for the contact book, including `inkbox_contact_create`, `inkbox_contact_update` and `inkbox_contact_lookup`. The contact book and notes sit alongside the assistant's inbox, texts and iMessage conversations. As with every other Inkbox action, work on them is scoped to the data of the single identity you chose when you connected.